**Reporting and documenting unanticipated problems in the clinical-trial-protocol skill**

Protocol Section 8.4, as Anthropic's clinical-trial-protocol skill lays it out, sets reporting routes for an unanticipated problem. The sponsor is notified within 24 hours. The institutional review board (IRB) is notified within the timeframe it specifies, typically 5-10 days. Whether the FDA must be told is for the sponsor to determine. The documentation describes the problem, analyzes how it meets the unanticipated problem criteria, and records actions taken to prevent recurrence, the impact on the research and participants, and protocol amendments or corrective actions implemented.